**Got a 400 with `environment_archived` while trying to edit an environment on the Claude platform. What's going on?**

The environment you targeted has been archived, and an archived environment cannot be updated. The Claude platform's beta Environments API reports that situation with HTTP status 400 and the error code `environment_archived`. The error's `details` object has the type `BetaEnvironmentArchivedErrorDetails` and carries `error_code: "environment_archived"` as well. Updates go through `POST /v1/environments/{environment_id}`, so check whether the ID in that request belongs to an environment that was archived with `POST /v1/environments/{environment_id}/archive`.